**Isn't OpenTelemetry some Anthropic monitoring product? I keep seeing it mentioned next to Claude.**

No, OpenTelemetry (OTel) is a vendor-neutral standard, and most observability platforms support it. The Claude API and the Anthropic SDK use it for tracing, which means your team can view Claude traces in the platform it already runs.

Two terms come up constantly. A *trace* is the full record of one request as it passes through your system. A *span* is a single step inside that trace. With Claude, a model request is one example of a span and a tool use is another, so a request that involves both produces a trace containing several spans.